Jeff Rubin is Senior Vice President and Chief Digital Officer at Syracuse University. Anthropic's Claude Enterprise customer Q&A, "Why Syracuse University gave Claude to 30,000 students, faculty, and staff," credits him with leading the university's rollout of Claude over the two years before the interview. That rollout reached every student, every faculty member and every staff member at Syracuse, a total of 30,000 people.